Somewhere in a dozen middleware layers, a logistics tracking agent on `claude-sonnet-5-6` alters its history between turns, and nobody knows where. The symptom is a Claude API 400 saying a `thinking` block "is bound to a different conversation", which means content before the block changed and it failed the preserved-thinking prefix check.

Reading the whole error comes first, since it can name the change. Claude Code can then find where the code makes it. The developer updates Claude Code:

```text
claude update
```

Then, in Claude Code inside the agent's repository, the developer runs:

```text
/claude-api preserved-thinking-migration
```

Looking by hand is also an option, and the change lies before the first block that the API names. Once it's found, the code should stop making the change and send updates at the end of the conversation instead, or new conversations can hit the same error.